`CMA_MAIL__PASSWORD` is the environment variable that holds the SMTP password for a self-hosted Claude Managed Agents server. Set it in the server's environment; the password is environment only and does not go in the settings file. It pairs with `username` in the `mail` settings. When the SMTP server needs no sign-in, remove `username` and set no password.